Angle-bracket escaping replaces `<` with `&lt;` and `>` with `&gt;` in a tool's output before it goes to Claude. Apply it to slow tools that use async tools on the Claude Messages API, whose real output is untrusted text. The result should also state where the output came from. An error message that quotes the output needs the same treatment. Separately, a risky tool should check its approval and its values against your own records before it starts any work.

```python
def label_and_escape(package: str, output: str) -> str:
    return f"Output of the tests of {package}:\n" + output.replace("<", "&lt;").replace(">", "&gt;")
```